**When Claude's reply goes missing during async work**

An application forwards a user's message while Claude is busy calling other tools, and no reply shows up. With async tools in the Claude API, on a supporting model, this often happens at that timing. For a message that isn't urgent, the remedy is to delay it until Claude ends its turn or makes `wait` its sole call. Also expect that words preceding a `wait` call may not come as a `text` block. The timing matters because Anthropic's recommended reply instruction travels in the answer to a call to the wait tool, and without that call nothing can carry it.